Wedia, a digital asset management company, saw Claude as a key enabler of its product roadmap at the time of Anthropic's case study. The company said it planned to expand Claude's role in three directions: generating social media content, providing AI-assisted creative collaboration tools, and developing more intuitive, conversational search interfaces. These were plans rather than delivered features, and their stated aim was to free creative professionals to focus on higher-value tasks.